Which model to prefer for new Claude API work depends on the earlier Mythos version a developer has in mind. Someone considering Mythos 5.1 is steered toward Claude Mythos 5.2 (`claude-mythos-5-2`), provided the organization is verified. Someone considering Mythos 5 is steered toward Claude Fable 5.2 (`claude-fable-5-2`). The earlier models have not been withdrawn: the previous version, Mythos 5.1, is still served as `claude-mythos-5-1`, and the older Mythos 5 as `claude-mythos-5`.